A gym chain's agent reviews equipment service records, with helpers reaching outside tools through an MCP server. On Monday that server failed and the job finished anyway. On Thursday the job ended with `program_error`. The developer wants to know if the two are related.

They could be. In Claude Managed Agents (beta), a failure of something the session depends on (the model, an MCP server, credentials) appears as `session.error` on the failing thread's stream. By itself it doesn't end a dynamic workflow run, which fits Monday. The run ends only if the failure makes one of its threads fail and the workflow lets that end the run, and then `result.error.type` is `program_error`, the same value a fault in the workflow's own code produces.

The type alone can't assign blame. To look for a dependency failure, read the run's threads, grouped by `workflow_run_id`, for `session.error`.